# Briefing: In-Client OAuth for Zoom Apps

**What it is.** In-Client OAuth authorizes a Zoom App from inside the Zoom client. The zoom-apps-sdk skill in the partner-built Zoom plugin, published in Anthropic's knowledge-work-plugins repository, calls it the best user experience for authorization, since the user is never redirected to a browser.

**How it runs.** The app fetches a code challenge and state from its backend, triggers authorization, waits for the result, and passes the code back for token exchange:

```javascript
const { codeChallenge, state } = await fetch('/api/auth/challenge').then(r => r.json());

await zoomSdk.authorize({ codeChallenge, state });

zoomSdk.addEventListener('onAuthorized', async (event) => {
  const { code, state } = event;
  await fetch('/api/auth/token', {
    method: 'POST',
    body: JSON.stringify({ code, state })
  });
});
```

**What the front end must do first.** The skill's initialization rules apply. `zoomSdk.config()` has to precede every other SDK method, and only the capabilities named in it can be used. Those capabilities must correspond to OAuth scopes in Zoom Marketplace, and the `unsupportedApis` list in the `config()` response should be checked so that the app can degrade gracefully.

**What the environment holds.** Five variables are listed for a Zoom App. `ZOOM_APP_CLIENT_ID` and `ZOOM_APP_CLIENT_SECRET` are copied from the app's App Credentials in Marketplace. `ZOOM_APP_REDIRECT_URI` is the OAuth redirect URL, formed by appending `/auth` to the server URL. `SESSION_SECRET` signs cookies and is a random string the developer generates. `ZOOM_HOST` is `https://zoom.us`, or `https://zoomgov.com`.